Turning off `WebSearch` or `WebFetch` in just Code, or everywhere apart from Code, became possible for third-party (3P) Claude Desktop deployments on 2026-12-10 with v19.9903.0. Computers on older versions pose a risk, since a list without any plain entry makes them disable all built-in tools. Keeping one plain entry or more avoids that. The list in question is `disabledBuiltinTools`.